**Q: Once the generated blurb is glued onto my chunk for embedding, can I still get the untouched chunk back from a search result?**

Yes. `ContextualVectorDB`, the Python class in the Claude Cookbook guide "Enhancing RAG with Contextual Retrieval" (September 13, 2024), keeps the original chunk text and the Claude-generated context as separate metadata fields. Each chunk gets six of them:

```python
"metadata": {
    "doc_id": doc["doc_id"],
    "original_uuid": doc["original_uuid"],
    "chunk_id": chunk["chunk_id"],
    "original_index": chunk["original_index"],
    "original_content": chunk["content"],
    "contextualized_content": contextualized_text,
}
```

`original_content` is the untouched chunk. Despite its name, `contextualized_content` holds only the generated context, not the context and chunk combined. Each result of the class's `search` method carries this dictionary under `"metadata"`.